**Letting an MCP header script read a token from the environment**

Whether a header script can still see a variable like `MY_REGISTRY_TOKEN` depends on where its MCP server was configured in Claude Code. The variable survives for user-scope and local-scope servers, managed MCP servers, claude.ai connectors, and servers handed over by the SDK or the `--mcp-config` flag. Inline servers in agent files keep it too when the file comes from `~/.claude/agents/` or managed settings, or is passed with `--agents`. In each of these cases Claude Code leaves credentials in the environment of the server's `headersHelper`, its connection-time header command.